Where does the summary go after the API condenses a long conversation partway through a request? It comes back in the API response and is round-tripped from there, statelessly. That behavior describes threshold compaction, the beta Messages API feature on Claude Platform that summarizes older context at a developer-set token count. The feature qualifies for zero data retention (ZDR), and Covered Models come with restrictions on that eligibility.